A developer of a flashcard-generating study app has picked a Claude model and effort level, then improved the prompt until the eval scores settled. She wonders whether any cheap check remains before she locks the configuration in.

One does. Picture the options as a model × effort grid, where each cell pairs a model tier with an effort level, and cheaper candidates lie down and to the left. Step 4 of an eval-driven cost-reduction search, run after the prompt climb, re-probes one cell down-left. She has two choices:

- the same model at one effort notch lower, or
- one model tier lower at the effort that just passed.

The check is worthwhile because prompt cleanup can make a previously failing cheaper cell viable. She runs the chosen cell with the improved prompt on her eval, and re-verifies prompt cache health afterwards, as after every model or effort decision.